**I've written the message list, the unsafe categories and the JSON format for my Claude batch moderation prompt. Should anything come after that?**

Close the prompt with three short notes:

```
Important Notes:
- Remember to analyze every message for a violation.
- Select any number of violations that reasonably apply.
- Do not include markdown formatting or code fences in your response.
```

The first tells Claude to examine each message in the batch. The second leaves the count open, so Claude is asked to report as many violations as reasonably apply. The third concerns the shape of the reply: if your Python code passes the text from the Claude API straight to `json.loads`, that text needs to be bare JSON, without markdown or fences around it.